**`GET /v1/compliance/review/items/{id}`**

`GET /v1/compliance/review/items/{id}` is the Safety Cases API route for reading the prompts and responses of flagged messages on Claude Models on Google Cloud (Anthropic managed). Google Cloud checks the IAM permission `complianceReviewItems.get` on it. That permission covers every workspace in the organization and, among the predefined roles, appears only in `roles/claude.admin`. Calls to the route are recorded in Data Access logs. Those logs start out disabled, so they have to be turned on before these reads can be audited.